**Q: My copy of the `ant` CLI is a few months old and works for everyday things. Is that good enough for an admin sign-in to Claude Console?**

Check it before you rely on it, because signing in with the `org:admin` scope calls for the latest version of the `ant` CLI. That scope is what lets a token manage a Claude Console organization.

Print the version you have:

```bash
ant --version
```

Then open the CLI's GitHub releases page at https://github.com/anthropics/anthropic-cli/releases and find the newest release. If your output is behind it, install the latest version with the curl script, Homebrew or `go install` before you sign in. Separately, your account needs the admin role in the organization.